Priya, a developer at a property management firm, has split a 200-page tenant handbook into small pieces of text for an assistant that she is building on the Claude API. A tenant types, "Can I repaint my bedroom?" and Priya is unsure what her program should do next with hundreds of pieces and one question.

She is building a RAG (retrieval-augmented generation) pipeline, and her pieces are called chunks. Once a document has been broken into chunks, the next step is finding which chunks are most relevant to the user's question. This is essentially a search problem: the program looks through all of the text chunks and identifies the ones that relate to what the tenant asked. The most common approach is semantic search, which uses text embeddings, numerical representations of meaning, to capture what the question and each chunk are about.